**How long does the dispatcher's certificate last in self-hosted Claude Managed Agents on Kubernetes, and where does it end up?**

The install command sets `-days 825`. The dispatcher, which gives each session a sandbox pod, serves this certificate, and the sandboxes trust it:

```bash
(umask 077 && openssl req -x509 -newkey ec -pkeyopt ec_paramgen_curve:P-384 -pkeyopt ec_param_enc:named_curve -nodes -days 825 \
  -subj "/CN=cma-dispatcher.cma.svc" \
  -addext "subjectAltName=DNS:cma-dispatcher.cma.svc,DNS:cma-dispatcher.cma.svc.cluster.local" \
  -keyout tls.key -out tls.crt)
kubectl -n cma create secret tls cma-dispatcher-tls --cert=tls.crt --key=tls.key --dry-run=client -o yaml | kubectl apply -f - &&
kubectl -n cma create configmap cma-dispatcher-ca --from-file=ca.crt=tls.crt --dry-run=client -o yaml | kubectl apply -f - && rm -f tls.key
```

It lands in two objects in the namespace `cma`: the TLS Secret `cma-dispatcher-tls`, with the certificate and key, and the ConfigMap `cma-dispatcher-ca`, with the certificate as `ca.crt`. The local `tls.key` is removed after both apply.